**The report I care about is already online as a PDF. Must I download it before Claude can quote it with page references?**

You can skip the download. The Claude Messages API accepts a PDF by URL: give the `document` block a source of type `url` and enable the citations feature on that block. In Python, the block looks like this:

```python
{
    "type": "document",
    "source": {
        "type": "url",
        "url": "https://assets.anthropic.com/m/1cd9d098ac3e6467/original/Claude-3-Model-Card-October-Addendum.pdf",
    },
    "title": "Document Title",
    "citations": {"enabled": True},
}
```

Replace the `url` value with your report's address. Place the block in the user message's `content` list, followed by a `text` block with your question. Citations of the PDF report their location as 1-indexed page numbers.